An IT administrator deployed a company-wide list of tool servers to every Linux host, runners included. The next morning, developers reported that their claude.ai connectors had vanished from sessions.

The cause is the enterprise-scope managed MCP file. Claude Code loads servers from it at a standard system path: `/etc/claude-code/managed-mcp.json` on Linux runner hosts and `/Library/Application Support/ClaudeCode/managed-mcp.json` on macOS hosts. In a self-hosted environment (public beta on Team and Enterprise plans), when this file is on the runner host, Claude Code skips the MCP servers that Anthropic's control plane delivers, including claude.ai connectors, apart from a few exceptions.

To see what was skipped, the administrator looks for a warning on the session child's stderr, which the runner records at the `debug` log level. Before v2.1.229, such sessions exited at startup instead. For HTTP and SSE servers without exclusive control, `managedMcpServers` in managed settings (v2.1.259 or later) is the alternative.